A script that keeps Claude's people list current has served a dental-supply wholesaler's engineering team well. It runs against their Claude Console organization, used for building with the Claude API. Now the office staff get claude.ai through a Claude Enterprise organization, and the script's author asks which ideas carry over.

Members carry over: the Admin API manages them in both kinds of organization. The remaining objects differ.

| Organization | What the Admin API manages |
|---|---|
| Claude Console | Members, workspaces, Developer API keys |
| Claude Enterprise | Members, groups |

The author should therefore keep workspace and Developer API key logic on the Console side and write group logic for the Enterprise side, where this work is called User management. Groups connect members to custom roles and belong to the parent organization. Credentials differ as well: a Console Admin API key for one, an Enterprise Admin API key for the other.